**`servers/add`, `servers/edit` and `servers/remove` in the MCP Inspector CLI**

`servers/add`, `servers/edit` and `servers/remove` are values for the `--method` flag of the MCP Inspector CLI, started with `mcp-inspector --cli`. A typical CLI run connects to an MCP server, sends one request and exits. These three methods instead write the catalog, the Inspector's file of named servers, and never open a connection to any server. They cover creating an entry, changing it and deleting it.

```bash
mcp-inspector --cli node build/index.js -e API_KEY=secret --method servers/add --server my-server
mcp-inspector --cli --method servers/edit --server my-server --rename my-renamed-server
mcp-inspector --cli --method servers/remove --server my-renamed-server
```